**Can several self-hosted Claude Code runners on one host mount a shared volume, as long as I give them different `--base-dir` paths?**

The recommended layout is the reverse. Put each runner in a separate container, pass the same `--base-dir` path in every one, and back that path with storage no other runner's container mounts. Each runner then has a working directory of its own.

Keeping the storage separate matters because runners using the same `--base-dir` on one filesystem share the repositories cloned there. So the path string is identical across containers while the storage behind it is distinct for each runner. This applies to Claude Code self-hosted environments, in public beta on Team and Enterprise plans.